Not every model in the Claude API accepts an operator instruction placed inside the `messages` list as `{"role": "system", ...}`. Send that entry to a model without support and the request fails with status 400. The accompanying text reads `role 'system' is not supported on this model`. Availability therefore depends on which model the request names, and this is why the feature, mid-conversation system messages, is described as model-gated.